**Q: It's called "parallel tool use", so I assume the Claude API requires me to execute the calls at the same time. Is a plain loop wrong?**

A plain loop is fine. Parallel tool use means Claude can put several `tool_use` blocks in one assistant turn, and the Claude API leaves the execution order to your application. Your options are:

- Run the calls concurrently, for example with `asyncio.gather` or `Promise.all`.
- Run them one after another, following the order of the blocks in the response.
- Mix the two approaches in whatever way fits your tools.

The exceptions are the computer use tool and the browser use tool. When several of their member tool calls arrive in one turn, you execute them in order and stop at the first failure.